Invalid credentials are the cause to suspect when Zoom Video SDK cannot upload a cloud recording to your Amazon S3 bucket, and the remedy is to verify the AWS access key or IAM role that Zoom uses for the upload. That diagnosis is the one given for the issue "Upload fails" in the Bring Your Own Storage (BYOS) guide, which is part of the partner-built Zoom plugin for Claude in Anthropic's knowledge-work-plugins repository.